# How to give @Claude access to a GitHub repository

These steps follow the `config-guide` skill of the claude-tag-troubleshoot plugin, a Claude Code plugin in Anthropic's claude-tag-plugins repository on GitHub. The plugin helps people set up and debug @Claude, the agent that answers when `@Claude` is tagged in a connected chat surface.

**Know the two settings first.** The skill warns that repository access is governed by two separate settings that people easily mix up:

- *Repository permissions*, which are set on an identity profile and give a session access to a repo.
- *Default source repos*, which are set on an agent scope (for example, a workspace or a channel) and list the repos that are auto-cloned into new sessions.

**Steps**

1. Install the Claude GitHub App on the repository.
2. In admin settings, add the repo to an identity profile's repository permissions.
3. Optionally, add the repo to an agent scope's default sources.

**Why the order matters.** Step 3 cannot stand in for step 2. An identity profile must permit the repo before the repo can appear as a default source on an agent scope. In the skill's words, "Listing a repo as a default source does not by itself grant access to it."

**When to do the third step.** The first two steps are the ones the skill gives for adding a repo. An admin takes the third when new sessions under that agent scope should have the repo cloned automatically.